Devraj is writing a Python script to upload and list his company's custom skills, which are packages of instructions that teach Claude in-house workflows. He has stalled at the first lines, hunting for a special header that he assumes the client needs before skill management calls will work.

He can stop looking. As of the Claude Cookbook notebook "Building Custom Skills for Claude", published October 15, 2025, the Skills API is generally available in Anthropic Python SDK 2.x, and `client.skills` needs no beta header. The client takes only the API key:

```python
import os
from anthropic import Anthropic

API_KEY = os.getenv("ANTHROPIC_API_KEY")
client = Anthropic(api_key=API_KEY)

skills_response = client.skills.list(source="custom")
```

This applies to `client.skills` on SDK 2.x, so Devraj should confirm his installed version. The notebook's example of using a skill in a message still calls `client.beta.messages.create`.